`--beta`, an `ant` CLI flag, takes the value `efs-2026-10-01` when you attach or detach customer-owned storage, the Enterprise Frontier Safeguards (beta) option that keeps a workspace's Sealed Safety Data in your own bucket. Attach and detach are workspace requests that set `inference_data_privacy`, and the CLI leaves the `anthropic-beta` header off them. In a Google Cloud Storage setup, add this to those commands:

```bash
--beta efs-2026-10-01
```

Requests on the External Storage, Anthropic's record of your bucket, already carry the header.